**Q: Where do Claude Code hooks go, and am I right that a project's settings win over my user-wide ones?**

You're right: project-level settings take precedence over user-level settings. Hooks, the commands Claude Code runs automatically on session events, live in JSON settings files at three levels:

- `.claude/settings.json` inside your repository holds project-level hooks, which you can share with your team.
- `~/.claude/settings.json` holds user-level hooks, which apply across all your projects.
- `.claude/settings.local.json` holds local project hooks, for personal configuration that you don't want to commit.

Organizations that want central control also have enterprise-managed policy settings available.